Most buckets at an astronomy-club newsletter tool announce new objects through their own notification settings, and a volunteer developer is about to repeat the trick for the bucket that receives Anthropic's investigation requests.

For the Amazon S3 Case bucket of Enterprise Frontier Safeguards (beta), Anthropic doesn't recommend changing those settings. Two approaches produce alerts for new Safety Cases (the requests) and Safety Notices (Anthropic's messages about them) while leaving the bucket unchanged.

The first is polling. A recurring job calls `ListObjectsV2` on `review-cases/` and `review-notices/`, compares each result with the previous run's list, and alerts on every new object.

The second relies on AWS CloudTrail. With data events turned on for those two prefixes, an Amazon EventBridge rule matches `PutObject` and `CompleteMultipartUpload`. Since Anthropic can overwrite a Safety Case file, that rule can fire again for the same file, so the handler reads `status`.